Leila's nonprofit runs a donation site, and she is not sure that its error-tracking organization has access to automated root-cause analysis. If it does not, she wants to know whether a daily triage agent would fail or pass off guesses as findings.

The agent in the Sentry triage quickstart for Claude Managed Agents handles both cases. For the top issues it calls the MCP tool `analyze_issue_with_seer`, which asks Seer for root-cause analysis and remediation guidance. If Seer is unavailable for the organization, the agent stops retrying and continues with clearly labeled model hypotheses. Its one-page report, `TRIAGE_REPORT.md`, states Seer availability explicitly alongside evidence, root cause and remediation guidance, so Leila can tell whether an explanation came from Seer or is a hypothesis.